**Q: Activity Feed aside, which Compliance API endpoints give back Purview labels?**

Two more can: the file metadata endpoint and the chat messages endpoint. In the Microsoft Purview sensitivity labels beta, which Anthropic announced on Dec 9, 2026 for eligible Claude Enterprise organizations, both can return labels for files in chats. That wording scopes these two endpoints to chat files. The other route is the Activity Feed, where a file's upload event can include the label's ID; Anthropic's example there is a spreadsheet labeled Confidential that someone adds to a project. Across the beta, labels are shown for Word, Excel, PowerPoint, and PDF files that members upload.